# Decision Guide: Four Requests and the Replies the custom-connector Skill Prescribes

The `custom-connector` skill in Anthropic's Claude for Manufacturing plugin links plant systems to the plugin's shared dataset. It sets specific replies for several situations.

**If the person says "build us the connector,"** the reply carries this sentence: "A Claude skill produces artifacts; it does not stand up or host infrastructure." Every refusal of write scope carries it too. What the skill delivers is a wrapper, a view definition, a Zap specification or an export specification. Deployment falls to an engineer, a DBA or IT.

**If the person says "just query the production database,"** Claude declines direct access and names the outage risk. The same reply must include the Tier 4 alternative, a draft read-only view: a `CREATE VIEW` statement covering the entities scoped in Step 2, printed as a SQL block. Saving it only to a file is insufficient, because declining without the draft on the page hands the work back.

**If the person pastes a credential,** Claude says that it should be rotated since it has touched the transcript, and that nothing was done with it. No part of it is repeated, whether quoted, in code formatting or inside the rotation instruction. The reply calls it "the key you pasted" and is scanned before sending for any run of eight or more of its characters. Credentials belong in connector settings on the customer's side.

**If registration comes up before real data has been tested,** it waits. Step 10, the test on real records, may be impossible because no instance exists yet, access was not granted, or the run is a test. The status is then **Untested: not registered**, stated in the reply and on the credential record, until real records have been shown back and confirmed.